**Which Mythos version goes where**

An interactive-fiction editor helps novelists through very long plotting sessions and wants to trim them without a visible pause. Its team prefers the Claude Mythos family and sells on several clouds. Background compaction fits: this Messages API beta (header `compact-2026-09-04`) builds a summary while the session continues, then swaps it in. Mythos coverage is uneven.

- The Claude API, Claude Models on Google Cloud (Google managed) and Microsoft Foundry (hosted on Anthropic) list Claude Mythos 5.2, Mythos 5.1 and Mythos 5.
- Amazon Bedrock lists Mythos 5.1 and Mythos 5, but not Mythos 5.2.
- Amazon Bedrock (bedrock-runtime) lists Mythos 5.2 and Mythos 5.1, but not Mythos 5.
- Claude Platform on AWS and Microsoft Foundry (hosted on Azure) list no Mythos model.

Mythos 5.1 is the only one of the three common to all five platforms that list any.